**Q: Do headers count when a fallback credit retry is matched to the refused request? I assumed only the JSON mattered, and my retry helper adds one extra beta.**

Betas count, and that extra one may be your problem. In fallback credit (a Claude Platform beta, `fallback-credit-2026-07-01`), the retry that redeems the token has to send the same betas as the refused request. A beta present on only one of the two can fail the match, and the error message is the same one that a body difference produces, so it won't point you to the header.

Log both `anthropic-beta` headers and make them agree. If they already agree and the bodies look identical, check whether your code removed thinking blocks.